Members of a Claude Team or Enterprise organization may be unable to view or delete their memory entries in Settings even though those entries still exist and are still part of data exports. Any custom data retention period covering chats keeps running, and the stored entries become usable by Claude again once an owner re-enables the feature. This is the state that results when an owner turns memory off at the organization level, which is not a deletion.